**OAuth in `mcpdo`**

`mcpdo`, the experimental MCP Inspector connection client, uses the same `oauth.json` and secret store as the other Inspector clients. A server that you have already authorized in one of them connects without a prompt.

```bash
mcpdo connect my-server
```

OAuth runs at connect time in `mcpdo`. Mid-session step-up is outside its scope and is handled by the one-shot CLI, `mcp-inspector --cli`.